The 20-task tau2-bench airline subset in Anthropic's Picking the Right Model workshop is built from four groups, described by passes out of three trials. Five tasks are hard but solvable: Haiku passed 0/3 while Opus at high effort passed 2-3/3. The set also holds all 5 tasks that Haiku passed 1/3, all 8 tasks that Haiku passed 2/3, and 2 easy anchors. Task 7 was left out because no configuration solved it. The Haiku and Opus models in the workshop's sweep are `claude-haiku-4-5` and `claude-opus-4-7`.